**How the clinical-trial-protocol skill generates Sections 8-11**

The clinical-trial-protocol skill in Anthropic's anthropics/healthcare repository produces protocol Sections 8-11, the operations and statistics content, by following the structure of the selected protocol template. The text is adapted to the specific intervention and indication under study. Four inputs feed it: the sample size results in `waypoints/02_sample_size_calculation.json`, the intervention metadata, the clinical research summary and the existing protocol draft.